**Q: What exactly is Claude Duet? Is it just another chat window for Claude?**

Claude Duet is an Anthropic app in which Claude works as a proactive agent, meaning it starts contact instead of waiting for a prompt. Anthropic describes four behaviors. Claude Duet comes to the user with whatever needs their attention, it completes the tasks the user asks of it, it keeps working after the user steps away, and it checks with the user before acting on their behalf. On that last point, Anthropic notes that Claude Duet is built to ask before important actions such as sending an email or making a purchase, but it won't always ask first, for example when it runs a task the user has scheduled.